**Three jobs that don't need a running agent**

A team wants formatting standards in place before the first session starts, a reviewer wants to inspect what an agent has saved, and a wrong note about a project convention needs to be fixed. In Claude Managed Agents, all three concern a memory store, the beta feature that keeps text documents across sessions. Seeding, review workflows, and correcting bad memories are each handled by managing the memory store directly through the API.